Starting Claude Code from a shell in a copy of an earlier conversation, with the earlier one left as it was, takes two flags. One selects the session to copy: `--continue` for the latest session in the current directory, or `--resume` for another. The second asks for a branch instead of a plain resume, and that flag is `--fork-session`. This command branches the most recent session:

```bash
claude --continue --fork-session
```